An email from tracy@qode.world is how a participant receives a private link for a one-to-one AI video or audio interview. Every participant gets such a link by email from that address. The sender belongs to Tracy AI Interviewer, Qode's AI interviewer, which hosts use through its plugin in the Claude marketplace.